**Someone told me the analytics in Gainsight's community plugin for Claude is just a single community health tool. Is that all there is?**

No. The Gainsight (Customer Communities) plugin, which connects a Gainsight Customer Community to Claude, does have a tool named analytics_community_health, but it is one of six whose names begin with analytics_. The full set in the Claude marketplace listing is:

- analytics_audience
- analytics_community_health
- analytics_content_performance
- analytics_individual_user_profile
- analytics_product_ideas
- analytics_user_trends

The names point to audience, community health, content performance, individual user profiles, product ideas and user trends. These six are the largest group among the plugin's 13 tools, ahead of four admin_ tools and three search_ tools.